**Q: From memory, an MCPB manifest takes `entry` for the main file and `minHostVersion` for the oldest supported host. Have I got those right?**

Neither field exists in the v0.4 manifest for MCPB, the bundle format for local stdio MCP servers. The main file is given by `entry_point`, nested inside the `server` block. The minimum host version is set with `compatibility.claude_desktop`, a semver range that blocks the install if the host is older. The schema uses `additionalProperties: false`, so unknown keys such as `entry` and `minHostVersion` are rejected.

```json
"server": {
  "type": "node",
  "entry_point": "server/index.js",
  "mcp_config": {
    "command": "node",
    "args": ["${__dirname}/server/index.js"]
  }
},
"compatibility": {
  "claude_desktop": ">=1.0.0"
}
```